**Q: Which accounts get Claude Tag, and who controls what it can reach?**

Claude Tag, the feature that adds Claude to a channel in a team workspace like Slack, is available for Team and Enterprise accounts. It was designed with organizations in mind, and the organization has full control over how much access Claude has to sensitive data and tools. That control also reaches the channel level: in each individual channel Claude is added to, you can decide what it works on, how often it chimes in, and how much it can do on its own.